**Sketching an agent on AWS, and I'd love to plug in Skills and an MCP server, or just hand it all to Managed Agents. Is any of that available if we call Claude through Bedrock's InvokeModel or Converse?**

None of it is. Those APIs belong to Amazon Bedrock's `bedrock-runtime` endpoint, which does not support Claude Managed Agents. It also lacks three agent infrastructure features: Agent Skills, the MCP connector and programmatic tool calling. Tool use itself is supported, including the Bash, Computer use, Memory and Text editor tools. Claude Platform on AWS is an Anthropic-operated alternative with AWS Marketplace billing and typically same-day feature access. Check the Availability section of each feature's page before you choose a platform.